**Self-check quiz: budgets and activity in Claude Managed Agents sessions**

These questions cover sessions in Claude Managed Agents, a beta product (header `managed-agents-2026-04-01`). A session runs an agent in an environment, and an optional `budget` caps its cost at public list rates.

**1. A session is idle with the stop reason `budget_reached`. What happened?**
Its list cost reached the cap, so it paused and went idle.

**2. Another session was created successfully without `initial_events` and has produced nothing. Is the budget to blame?**
No. That session is only registered. It acts as a state machine that tracks progress, events drive execution, and it has not yet been sent a user event.

**3. Which value caps a session at $1.25: `1.25`, `"1.25"`, `125` or `"125"`?**
The answer is `"125"`. The amount is whole US cents, and it is a string because the API avoids ever applying floating-point rounding to it.

**4. What goes inside `max_list_cost`, and how would $5 be written?**
It holds an `amount` and a `currency`: `{"amount": "500", "currency": "USD"}`. C# and Go spell these `MaxListCost`, `Amount` and `Currency`; Java and PHP call the outer field `maxListCost`.

**5. Can the cap be set in euros?**
Not currently. `USD` is the one supported currency.

**6. Session A was created with a budget and session B without. Which operations are open to each?**
Session A's budget can be changed or removed later. Session B can't be given a budget, because attaching one is possible only at creation.